Dropping one add-in's stale sideloaded manifest while leaving every other Office add-in intact calls for a tool scoped to that add-in's `<Id>`. The claude-for-msft-365-install plugin avoids `office-addin-dev-settings` for this, since its `debug` command reports trouble with that tool's removal path on customer calls. The plugin ships scripts that edit files or the registry directly instead: `scripts/clear-addin-cache.sh` for macOS and `scripts/clear-addin-cache.ps1` for Windows.

```powershell
.\scripts\clear-addin-cache.ps1 -Id <GUID> -Apply
```